Seeing that "checkouts are flowing" shows that the checkout path works and does not establish the health of the whole payment provider. Anthropic's On-Call Kit uses this example to explain why a healthy proxy signal covers only what it measures. Accordingly, Claude is instructed to withhold the `stale` label (for an open incident that looks abandoned) whenever its checks cannot observe the actual symptom. When it does post a "looks stale" nudge, a single line of evidence has to go with it. Both instructions are in the kit's ONCALL.md on-call policy template.